**`navigate` timed out, but the `screenshot` after it is harmless. Can I still take it?**

*Seems like Claude would benefit from seeing the page anyway.*

No. In a hand-written executor for the Claude API's browser use tool (`browser_toolset_20260801`), a failed call ends execution for that turn, whatever the later actions are. Answer the `navigate` call with `is_error: true` and a description of the timeout. Then answer the `screenshot` call, and any others after it, with `is_error: true` and this text, character for character:

```
Not executed: an earlier action in this turn failed.
```

All of these `tool_result` blocks go in the next `user` message and echo `"toolset_name": "browser"`. Omitting the skipped ones isn't an option, since an unanswered call causes the next request to be rejected.